Hana sells handmade ceramics online and pays her packers and her product photographer through online payment services. In January she asks whether she has to send each of them a tax form herself.

According to the gotchas file of the tax-season-organizer skill in Anthropic's small-business plugin, contractors paid via PayPal or Stripe may already receive a 1099-K from those platforms. For that reason, instructing a user to file a 1099-NEC for every contractor paid through PayPal is listed as a bad pattern.

The skill tells Claude to flag the overlap between the two forms and defer to the accountant. Its sample wording reads: "Your accountant should confirm whether you also need to issue a 1099-NEC — double-reporting is an issue some accountants handle differently." Hana gets the overlap pointed out, and her accountant decides whether the additional forms go out.